Usage credits, rather than plan limits, pay for one Claude model on certain subscriptions. For Pro plans and for standard seats on Team and seat-based Enterprise plans, Claude Fable 5.2 falls outside the included limits except during limited-time launch offers. Access itself is broader than that: as of November 12, 2026, Anthropic said every paid plan can use Fable 5.2, with the plan determining how the model counts against usage.